**I pass `T0123ABCD`-style values as `slack_workspace_id` to `anthropic_beta_claude_tag_slack_channels`. The `slack_workspace_id` nested under `sources` will match that value, correct?**

No, the two attributes share a name but hold different identifiers. The required argument of this Anthropic Terraform provider data source takes Slack's identifier for the workspace, as in a channel's `slack.workspace_id`. The nested one belongs to the `slack_workspace` level, where it is the only attribute: a read-only string holding the workspace's identifier, which starts with `slws_`. That level has the same shape under `items.sources.instructions`, `items.sources.model` and `items.sources.reply_mode`, each of which tells you the settings level a channel's value comes from. For the model setting, the path is `items.sources.model.slack_workspace.slack_workspace_id`.